"Are we sending a DMCA takedown, triaging one we received, or drafting a counter-notice?" is the question Claude is told to ask, once, when a user runs the takedown command of Anthropic's ip-legal plugin without a flag. Each choice corresponds to a mode. Sending means `--send`, which produces a §512(c)(3) notice; triaging a notice someone sent you means `--respond`; and countering means `--counter`, which produces a §512(g)(3) counter-notice. All three are modes of `/ip-legal:takedown` in the anthropics/claude-for-legal repository.